**A conversation about pasting a token budget into a system prompt**

Priya had added this line to the system prompt of a research agent that calls Claude Opus 4.5 through the Claude API:

```xml
<budget:token_budget>200000</budget:token_budget>
```

"I wanted to switch on context awareness," she told Tomás, "so the model keeps track of how much of its window is left."

"That tag isn't yours to send," Tomás said. "The API injects it. Context awareness is automatic, with nothing to enable."

"Then why hasn't my agent been getting it?"

"Only two models have the capability: Claude Sonnet 4.5 and Claude Haiku 4.5. They follow their remaining context window over the whole conversation, so on a long task they work against the space that's left and don't have to guess. Claude Opus 4.5 doesn't receive the tags, and neither does any other model."

Priya considered swapping models. "Could I move to Claude Sonnet 4.5?"

"Check where you run it. It's retired on Anthropic-operated platforms. Partner-operated platforms decide their own retirement schedules, so there the answer depends on the partner. Claude Haiku 4.5 is the other model with context awareness."

"And if I want neither of those, but I still want the model to have a number to work to?"

"Task budgets are the way to give a model an explicit budget. Two cautions: they're in beta, and they work only on models that support them, so look up your model before you design around them."

Priya deleted the line from the prompt and opened a ticket to find out which of her candidate models support task budgets.